**Q: I run Claude Code sessions on a laptop and a desktop. Can I get pinged when Claude needs me? And can it check with me before one session messages a session on the other computer?**

Two settings cover this. With `inputNeededNotifEnabled`, you get a push notification when Claude is waiting on you. With `isolatePeerMachines`, Claude Code asks you before Claude messages one of your sessions on another machine.

Both keys are accepted in any Claude Code settings file. You can use the user file (`~/.claude/settings.json`), the project file (`.claude/settings.json`), or the local file (`.claude/settings.local.json`), and your organization can place them in the managed settings that it deploys.